**A missing hostname that can break connector sign-in**

Sign-in can fail on a Claude Enterprise MCP tunnel even though the OAuth authorization server has both a route and split metadata. The risk concerns authorization servers inside your network or behind a source-IP allowlist that blocks Anthropic. Prevent it by opening `/.well-known/oauth-protected-resource` for the MCP server in question and looking for the route's hostname under `authorization_servers`. Correct the document if the hostname is absent. With it listed, the Owner adds the connector the standard way.